A warehouse-robotics vendor on Claude Platform on AWS is turning its log-explainer from single Claude Sonnet 5.5 calls into a long-running agent. The developer worries that the agent version may need another model to keep control over the processing location, and asks where session data will be stored.

No model change is needed. On Claude Platform on AWS, data residency is available for the Messages API and for Managed Agents, with the same model list for both, and Claude Sonnet 5.5 is on it. What moves is the setting: `inference_geo` (`"us"` or `"global"`, for where model inference runs) goes from each request into the agent's model configuration.

Storage is governed by workspace geo, which controls where data is stored at rest and where endpoint processing occurs. It can't be configured on this platform, and Managed Agents sessions there run with workspace geo `"us"`.